The backend of a knitting-pattern helper always starts conversations from one fixed revision of its agent. That revision's Claude model now has a retirement date, and the maintainer needs the steps that keep customers chatting.

With Claude Managed Agents (beta), creating a session with an agent version returns a 400 error once its model or its advisor model (a second model that the agent consults) is retired. The fix begins with updating the agent. An update to a new model replaces the whole `model` value, so the maintainer retrieves the agent and resends the settings worth keeping: `effort`, `speed` or `inference_geo`. An omitted `speed`, for example, becomes `"standard"`.

The fixed revision is a version pin, and pins keep the old agent version. The session-creation code has to pin the new version, or it goes on requesting the one with the retiring model.